A museum's lone developer, Inès, is prototyping a talking exhibit guide and wonders whether a single object can handle both the thinking and the speaking.

In the Claude Cookbook's ElevenLabs voice assistant notebook, the two jobs go to two separate Python clients, each with its own key. The Anthropic client calls Claude to generate replies. The ElevenLabs client handles both transcription and speech synthesis and is pointed at `https://api.elevenlabs.io`.

```python
import anthropic
import elevenlabs

elevenlabs_client = elevenlabs.ElevenLabs(
    api_key=ELEVENLABS_API_KEY, base_url="https://api.elevenlabs.io"
)
anthropic_client = anthropic.Anthropic(api_key=ANTHROPIC_API_KEY)
```

`ELEVENLABS_API_KEY` and `ANTHROPIC_API_KEY` are the two keys loaded earlier from a `.env` file. From here on, Inès uses `elevenlabs_client` for `speech_to_text` and `text_to_speech` calls and `anthropic_client` for `messages` calls to Claude.